ZSky, an image-finishing plugin on the Claude marketplace, does its work locally. Its listing states: "Everything runs on your machine, on files you provide." The thumbnails, ad sets, conversions and other outputs it describes are therefore produced on the user's own computer, from files the user supplies to it.